In a TypeScript Agent SDK session that reuses a recorded system prompt, a newly selected agent's system prompt doesn't take hold until the session is compacted. In other sessions it arrives on the next turn. The agent's model override and its hooks come into force on the next turn as part of the switch. All of this follows from passing `agent` to `applyFlagSettings()`, the `Query` method that is available only in streaming input mode.